**`image_dimensions_too_large` and the 13.15.0 error codes in the Anthropic C# SDK**

`image_dimensions_too_large` is an error code that the Anthropic C# SDK added in version 13.12.0 (2026-11-20). More codes came in version 13.15.0 (2026-11-30): `api_key_requester_unconfirmed` was added to the Admin API, and `user_profile_cleared` was added to workspace updates. Version 13.15.0 also added error codes for the size limits of cost reports.